A factory's IT lead learns that the control-room PCs are being cut off from `downloads.claude.ai`. They already run the standard Claude Desktop on third-party (3P) package, and the offline installer she downloaded, which has the VM workspace bundle and Claude CLI binary built in, carries the same version number.

When the versions match, `Add-AppxProvisionedPackage` alone fails with error `0x80073CFB` and removes the standard package's provisioning. Instead, she copies the offline `.msix` to each device and works through six steps in order, on one device first:

1. Check where each user's data is.
2. Quit Claude Desktop.
3. Back up each user's data.
4. Remove the standard package.
5. Provision the offline package.
6. Check the result.

Between steps 4 and 5, nobody may sign in to Windows, sign out, or restart the device.